**Whose move is it after a response arrives?**

Each response in a programmatic tool calling exchange leaves either the client or nobody with work to do. The client owes a result when code that Claude is running in the code execution container (version `code_execution_20260120` or later) has stopped at a tool call. To find out, inspect two things in the Claude API response. First, look at each `tool_use` block for a value like this one:

```json
"caller": { "type": "code_execution_20260120", "tool_id": "srvtoolu_abc123" }
```

Second, look at why the response ended. A code execution `caller` together with `stop_reason: "tool_use"` identifies a pause, as opposed to a finished code execution.